A first experiment in having Claude open a documentation site and explain how to get started can be a few lines of Python. Create a client with Anthropic's SDK, choose `claude-opus-5-6`, cap output at 2048 tokens, and send the prompt:

```python
client = anthropic.Anthropic()
response = client.messages.create(
    model="claude-opus-5-6",
    max_tokens=2048,
    tools=[{"type": "browser_toolset_20260801"}],
    messages=[{"role": "user", "content": "Open example.com/docs and tell me how to get started."}],
)
```

The `tools` line declares the browser use tool. Your application operates the browser and runs the calls that come back.